**Coordinate clicks on highly dynamic webpages**

An interface drawn on a canvas, a virtualized list, or a page that re-renders as it scrolls may offer no stable handle on its elements. A supported model such as Claude Sonnet 5.5, driving such a page through the Claude API, switches to screenshots and coordinate clicks there. The cause is a limitation of the browser use tool, `browser_toolset_20260801`: its element references, identifiers like `ref_3` that name an element on the page, are provided on a best-effort basis and aren't guaranteed on highly dynamic pages.